A legal operations analyst has been told to make Claude better at a task her team repeats every week. She is about to write the whole thing herself, then stops to ask whether somebody else has already built and shared something similar.

The place to check is the Claude skills catalog, which is Anthropic's public catalog of community-contributed skills. Anthropic's guide "Claude for the legal industry" lists it as a resource and calls it "useful for finding pre-built legal skills before authoring your own." The order in that description fits her case: she looks through the catalog first for a legal skill that already exists, and turns to authoring her own afterward if she still needs one. The catalog is public, and its skills are contributed by the community.